A new AI vendor and new data collection or processing each call for a further review beyond the feature risk assessment (FRA). The vendor case uses `/ai-governance-legal:vendor-ai-review [vendor agreement]`, skipped only when the launch review already covered it. The data case uses `/privacy-legal:pia-generation [feature]`, which yields a privacy impact assessment (PIA). Both the PIA and the FRA must exist, and because their treatment of risk will probably overlap, that overlap gets flagged so nobody repeats the work. These handoffs are written into feature-risk-assessment, a `product-legal` skill in Anthropic's `claude-for-legal` repository.